Kwame's note-taking app lets people switch between Claude models. He has started drafting a chain of `if` statements to strip out request settings that one model or another won't take, since he doesn't want a switch to break requests.

`ClaudeForFoundationModels`, the beta Swift package that bridges Claude to Apple's Foundation Models framework (OS 27 betas), handles this through capabilities. Each `ClaudeModel` declares what it accepts: sampling parameters, effort levels, adaptive thinking, structured output and image input. The bridge reads those declarations to decide which request fields to send. This matters because sending a field that a model rejects is a hard error.

The compiled-in constants carry the right capabilities, so Kwame only names the model and passes his credential as `auth`:

```swift
ClaudeLanguageModel(name: .opus5_5, auth: auth)
```

For a model ID that isn't compiled in, he has to declare the capabilities himself.